The Sazabi connector lets Claude work directly with a user's production data. One of the uses named in its Claude marketplace listing is asking questions about logs in plain English. The listing's example question is "why did checkout errors spike last night?" Sazabi, the product behind the connector, is an AI-native observability and security platform that ingests logs and traces from across a user's stack.